The head of a small marketing team suspects that her group's weekly campaign report could be packaged for Claude Cowork, but she wants a way to judge whether the effort makes sense.

Anthropic's Claude Cowork product guide lists three signals that a plugin, a pre-built toolkit for a role or workflow, is a good fit. The first is that the user keeps re-explaining the same workflow to Claude every session. The second is that the task touches several tools in sequence; the guide's example is "pull from CRM, draft in Docs, send via Slack". The third is that the team has a "right way" of doing the thing and wants Claude to follow it consistently.

She can hold the weekly report against each signal: whether she repeats the instructions, whether it crosses several tools, and whether her team has a settled method.